**Our project-level webhooks survived the switch to the new Claude Security, but the one covering the whole organization disappeared. Can we get it back?**

Yes, by creating it again. Organization-wide webhooks weren't copied in the move from the earlier version of Claude Security, retired November 23, 2026, whereas a project's own webhooks were copied where possible. An organization owner can recreate an organization-wide webhook on the Webhooks page by choosing "All shared projects." If you aren't an organization owner, ask one to set it up. Claude Security, which scans codebases for vulnerabilities and can send a webhook when a new finding is added, is in beta on Enterprise plans.